An office manager at a dental practice handles the same insurance follow-ups every week and wants Claude to learn her routine as a reusable package. She has never written software and would rather talk it through.

The create-cowork-plugin skill is written for this kind of request. It belongs to the cowork-plugin-management plugin in Anthropic's GitHub repository anthropics/knowledge-work-plugins. In a Claude Cowork session, it guides a user through building a new plugin from scratch by conversation and ends by delivering a ready-to-install `.plugin` file. A plugin here is a self-contained directory that extends Claude's capabilities.

There is one requirement she has to meet: the skill needs the Cowork desktop app environment with access to the outputs directory, because that is how the final `.plugin` file is delivered. Its description lists requests such as wanting to create, build, scaffold or design a plugin.